**Decision guide: a new Sentry error produced no pull request**

The Sentry autofix quickstart (`managed-agents/sentry-autofix` in anthropics/claude-quickstarts) receives a Sentry webhook, starts a Claude Managed Agents session, and lets the agent read the issue through the Sentry MCP server. When nothing comes out, these questions locate the break.

**What did the webhook return?**
- 401: the signature check failed. Either `SENTRY_CLIENT_SECRET` belongs to a different integration, or a proxy re-serialized the body, and the signature covers Sentry's exact bytes. Copy the Client Secret again.
- `{"ignored": true}`: expected for any event other than `issue` / `created`. For a new issue, check that `SENTRY_PROJECT` matches the project slug.

**Was a session started?** If the log says "fixes are already running", the host was at `AUTOFIX_MAX_ACTIVE` and skipped the issue. No redelivery will come from Sentry, so raise the limit or run `npm run fix -- <SHORT-ID>` when there is room.

**Could the session reach Sentry?**
- `mcp_egress_blocked_error`: restore `allow_mcp_servers: true` in `environment.yaml`, then re-run `./agents/setup.sh`.
- No Sentry tool calls, or a session parked on a confirmation: the tools were disabled or switched to `always_ask` in the Console. Return all five to enabled and always allow.
- A 403 from Sentry in a tool result: the OAuth grant lacks the skill, or the organization rejects user-bound OAuth tokens. Run `npm run sentry-login` and approve **Inspect Issues & Events** and **Seer**. Should the login answer that Sentry "granted more than this quickstart asked for", the token carried a scope outside `SCOPES` in `src/sentry-login.ts`; nothing was saved and the previous credential stands. Read which scope the message names before widening that list.

**Did the money run out?** A run marked `failed` with `stopped: budget_reached` hit `AUTOFIX_MAX_USD`. Raising the paused session's budget in the Console resumes it.